**`chat_metrics`, `claude_code_metrics` and `cowork_metrics`**

These three objects sit on every row of the Claude API's Get Connector Usage endpoint (`GET /v1/organizations/analytics/connectors`; Claude Enterprise plan, `read:analytics` scope). `chat_metrics.distinct_conversation_connector_used_count` counts the distinct Claude.ai conversations in which the connector was used. `claude_code_metrics` and `cowork_metrics` each hold `distinct_session_connector_used_count`, which counts distinct Claude Code sessions and distinct Cowork sessions respectively. In date-range mode, which `starting_date` enables, the counts are approximate with a typical error under 2%. They are null on aggregated rows where a distinct count cannot be computed.